**`tool_choice` set to `any` or a named tool, with thinking (Claude API)**

`tool_choice` is the Claude API parameter that can force Claude to call a tool. When it is set to `any` or to a named tool, the response starts with the tool call, so no thinking block comes first. To leave room for thinking, set `tool_choice` to `auto` and state in the prompt when the tool should be called. A forced call is one of the causes to check when a response has no thinking block.